**I keep typing out message dictionaries by hand every time I extend a conversation with Claude in Python. Is there a tidier way to build up the history?**

Write two small helper functions, one for each role:

```python
def add_user_message(messages, text):
    user_message = {"role": "user", "content": text}
    messages.append(user_message)

def add_assistant_message(messages, text):
    assistant_message = {"role": "assistant", "content": text}
    messages.append(assistant_message)
```

`add_user_message(messages, text)` appends a message with the "user" role to your `messages` list, and `add_assistant_message(messages, text)` appends one with the "assistant" role, which is how you record a reply from Claude. These are functions you define yourself. They only build the local list, so you still have to send that full list to Claude with every request, because the Anthropic API keeps no conversation history.